Install only from trusted sources: that is Anthropic's advice for the small TypeScript functions that customize Claude Code by running before, after, or in place of what it does. The reason Anthropic gives is that these functions, called mods, run without a sandbox. Its wording is "Mods aren't sandboxed, so install them only from sources you trust."